The developer of a language-tutoring app edits the system prompt of old lesson transcripts, then sends them all as one bulk job to generate follow-up exercises. The transcripts include Claude's earlier reasoning, and she wants to know what becomes of it now that the instructions ahead of it differ.

Her job runs on the Message Batches API, and the earlier reasoning is stored as thinking blocks. Changing `system` makes those blocks fail the prefix check, which verifies that everything before a block is unchanged since Claude produced it. If an item doesn't set `thinking.block_binding.prefix_mismatch_behavior`, there are two possible outcomes: the API removes the invalid blocks, or, on some models, it can pass them through. No 400 error is returned in either case. Because the unset behavior varies by model, she can choose explicitly in each item's `params.thinking`, where `"drop_block"` drops invalid blocks.